Marta designs brackets and housings for a small bicycle-parts workshop. She often talks a design through with Claude, then switches to Autodesk Fusion and repeats every step by hand. She wants the conversation and the model to be connected.

The Autodesk Fusion plugin in the Claude marketplace is made for this. Its listing describes its purpose as "Create, modify, and inspect CAD geometry in Fusion," where CAD means computer-aided design. The plugin works through the Fusion MCP server, which connects Claude to a live Autodesk Fusion session. Over that connection, Claude can send tool requests and perform real-time modeling and command-based operations directly in Fusion.

Marta finds the plugin at claude.com/marketplace/plugins/autodesk-fusion, where the page offers "Add to Claude." The server requires Autodesk Fusion, which must be installed and running locally on her computer.